# Troubleshooting: A Shell Command Ran Unsandboxed Despite the Claude Code Policy

**Symptom.** Your organization requires Bash sandboxing, the Claude Code feature in which the operating system limits where Claude's shell commands write and which hosts they reach. A shell command nevertheless wrote or connected somewhere that the policy should have blocked.

**First check.** Run `/status` at the Claude Code prompt. If the `Setting sources` line lists `Enterprise managed settings`, the policy loaded. Three kinds of commands and sessions can still run outside its limits: excluded commands, typed commands, and Anthropic-hosted sessions.

**Cause 1: the developer typed the command.** Anything that a developer enters after `!` runs unsandboxed in most sessions. This makes `!` the wrong way to test a policy. For a valid test, open a project folder other than your home folder and start Claude Code this way:

```bash
claude --permission-mode manual
```

Ask Claude to run `touch ~/sandbox-probe` and approve it. The command should fail with `Read-only file system` on Linux and WSL2, or `Operation not permitted` on macOS.

**Cause 2: the command matched an exclusion.** A command that matches an `excludedCommands` entry can skip the sandbox, with access to the same files, credentials, and hosts that the developer has. Look beyond your managed list. Developers can add entries on top of it, for example in `~/.claude/settings.json` or with the `--settings` flag, and their entries have the same effect as yours.

**Cause 3: the session ran in an Anthropic-hosted environment.** There, Claude Code can start even though the sandboxing dependencies are missing. When that happens, it runs commands without the sandbox, so the organization's limits do not apply to them.